Requests for shorter responses go directly in the prompt: when Claude's output runs longer than wanted, the developer can tell it to be concise or to reduce its verbosity. The unit chosen for a length limit matters. LLMs count tokens instead of words, so an exact word count or a word count limit is less effective than a limit expressed as a number of sentences or paragraphs.